# Design note: preserving a way back from self-hosted Claude Managed Agents 0.20.0

**Context.** A team runs self-hosted Claude Managed Agents 0.18.0 on Google Kubernetes Engine (GKE) and is moving to 0.20.0. The upgrade includes a migration, a database schema change that can't be undone. A rollback might require restoring a backup, and a restore loses everything written after the backup. The four decisions below limit damage that is hard to reverse.

**Decision 1: start with dynamic workflows off.** Release 0.20.0 turns dynamic workflows on by default. As soon as one workflow has run, restoring a backup is the only rollback left. The server setting `workflows.enabled` therefore stays `false` until the team is sure that it will keep 0.20.0. On Kubernetes, server settings go under `server.config` in the new release's copy of `cma-server-values.yaml`:

```yaml
release: 0.20.0
server:
  config:
    workflows:
      enabled: false
```

The setting goes only in the new release's files, because the old release doesn't start with a setting that it doesn't support.

**Decision 2: postpone `skills.store`.** This setting keeps skills in a bucket. After servers have run with it, 0.18.0 and earlier releases don't start on that database. It waits for the same point of commitment as workflows.

**Decision 3: fix pooling before the upgrade.** If servers reach the database through the PgBouncer connection pooler in transaction mode, the way they connect must change beforehand, or sessions can end permanently. Connection strings written by the team also get checked for forms that stop the server from starting.

**Decision 4: hold GKE cluster upgrades.** While the cluster or the sandbox chart still uses `v1alpha1` instead of `v1beta1`, a cluster upgrade can break sandboxes. The team holds those upgrades and rehearses the steps for its GKE version. On GKE 1.36.3-gke.1767000 or later, it deploys with Helm 3 or Helm 4.1.1 or later, since the sandbox chart can refuse Helm 4.0.0 through 4.1.0.